**Why some Claude evals run fine and get ignored**

An eval can execute correctly and still produce a number nobody acts on, because the app's owner never saw what was tested. Trust comes from the owner looking through the real cases and agreeing that they match the Claude app's traffic, with no obvious gaps and nothing that doesn't matter. A summary of the cases is no substitute. In the `/claude-api build-eval` workflow this is the input sign-off, and work does not proceed until the owner says yes.